**The four modes of the renewal-tracker skill**

Anthropic's claude-for-legal GitHub repository includes a commercial-legal plugin for in-house contracts work. One of its skills, renewal-tracker, maintains a renewal register, a YAML file of agreements and their cancel-by dates (the deadlines for giving notice before a contract renews). The skill is organized into four modes. Modes 1 and 3 fill the register, and Modes 2 and 4 report from it.

Mode 1 ingests a single renewal. When the saas-msa-review or vendor-agreement-review skill comes across a renewal clause during a contract review, it passes a record along, and Claude is instructed to append that record to the register. An existing entry for the same counterparty prompts a question to the user: is this a replacement, meaning a renewed agreement, or an additional agreement?

Mode 2 reports what is coming up.

Mode 3 populates the register by scanning connected systems. It applies when MCP connections to outside tools are in place and the register is empty or stale. Claude is to query the CLM (contract lifecycle management system) for every agreement with status "Active" and a renewal date field, then query DocuSign for envelopes completed in the last 24 months whose metadata contains "subscription", "renewal" or "auto-renew". The renewal mechanics of each hit go into the register.

Mode 4 is what the skill calls "the bad news report". It lists agreements whose cancel-by deadlines have passed with no cancellation recorded, and it closes with three options: negotiate a late cancellation, which in the skill's words "rarely works but worth asking"; accept the renewal and mark next year's cancel-by date now; or check the agreement for other termination rights, for convenience or for cause.